A brand protection manager at a toy maker has a demand letter with a reply date three weeks away. She knows a response has to be written, read by the legal team and signed off, and she wants to know when the company has to make up its mind.

In receive mode, the `/ip-legal:cease-desist` skill from the ip-legal plugin in Anthropic's claude-for-legal repository sets an internal decision deadline, separate from the date the sender named. The skill says this date is typically the sender's stated deadline minus enough time to draft, review and approve a response. It tells Claude to flag that date on the calendar. The triage memo records it on its own line, beneath the sender's date:

```markdown
- **Their stated deadline:** [date]
- **Our internal decision deadline:** [date]
```